Restaurant owners describe their business, and a model returns an HTML opening-hours widget. The developer grading these widgets wants to see them rendered, so her first attempt drops each one straight into a table cell on her own eval page.

Claude's eval and hillclimb workflow treats model output as data, and a hand-written page (one made in addition to the generated `report.html`) has a single way to display model-written HTML. It goes in an `<iframe>` whose `sandbox` attribute has no `allow-` flags at all. The HTML itself is placed in `srcdoc`, escaped like any other attribute value by the one escape function that the generator script uses everywhere:

```js
const preview = `<iframe sandbox="" srcdoc="${esc(modelHtml)}"></iframe>`;
```

She adds no flag even when a widget contains a script. Model-written SVG is handled differently: it is shown only as an `<img>`.